**Q: How did a health insurer like Curative try out agents without putting patient data at risk early on?**

Curative's advice is to experiment away from protected health information (PHI) first. For a long time Gwen, its provider-contracting agent on Claude, was barred from PHI, which meant that early mistakes happened in lower-risk settings. CEO Fred Turner said, "We learned how to do it there and then transferred it over into PHI land." As of the November 10, 2026 claude.com article on the company, some of Curative's agents do touch PHI. In those places, back-end controls limit what enters a conversation, and agent activity is logged for audit.